**The `hillclimb` command in the Claude API skill**

`hillclimb` is a command of the Claude API skill that searches automatically over a workload's configuration, trying changes to effort level, model and prompt and measuring each against an evaluation set. It does not start spending immediately. The command first asks four questions, then lays out a plan, and holds until the user approves it. In Anthropic's first tau2-bench retail search, the plan left the user simulator, grader, caching, temperature and tasks unchanged.